The administrator who deploys an internal research assistant asks the development team a practical question: do the lookup functions run as a separate program that she has to launch and monitor? For custom tools in the Python Claude Agent SDK, the answer is no. Functions decorated with `@tool` and bundled by `create_sdk_mcp_server()` are executed by the SDK locally, in the same process as the application, with no subprocess. The bundle is called a server and is passed to the `mcp_servers` option of `ClaudeAgentOptions`, for example as `mcp_servers={"research": research_server}`, but it lives inside the running Python program. When the model picks a tool and its arguments, the SDK runs the function there and sends the result back to the model. Anthropic's agent-sdk-workshop guided demo runs its four research tools this way.